`design-space-explore`, a skill in the Claude for Manufacturing plugin, needs either Autodesk Fusion live or a custom CAD connector live. Without one it cannot generate variants, and it names exactly what is needed, quoting the `custom-connector` skill's `reference/known-systems.md`. The same gap affects `rfq-to-quote`: its design step is skipped, and its hours fall back down the ladder with a label saying so. `trade-study-report` is unaffected by a missing CAD connection, according to the plugin's degradation map.